Describing the JSON that Claude should return looks like an ordinary class definition in the Claude Ruby SDK. Here a product review is reduced to one text value and one true-or-false value:

```ruby
class Review < Anthropic::BaseModel
  required :summary, String
  required :recommended, Anthropic::Boolean
end
```

Each line names a key and its type, with Ruby's `String` for text and the SDK's `Anthropic::Boolean` for the flag. The class works as a Claude API structured outputs schema because it uses `required` declarations and inherits from `Anthropic::BaseModel`.